**Q: My school doesn't use Illustrative Mathematics. Will my plans from `k12-lesson-plan-creation` still be full of its jargon?**

They shouldn't be. When a math lesson is "not IM-confirmed", meaning no sign of Illustrative Mathematics (IM) appeared in the conversation, the math reference of Anthropic's `k12-lesson-plan-creation` skill tells Claude not to use IM-specific terminology. It spells out what that rules out: no names of MLRs (the numbered routines used in IM-confirmed plans), no Compare and Connect, and no Stronger and Clearer Each Time. For student talk, Claude is told to use Think-Pair-Share and Turn-and-Talk. Think-Pair-Share appears on both branches, since it is also listed among the routines for IM-confirmed lessons. The lesson still runs Launch → Explore → Discuss → Synthesize → Exit Ticket.